**We've shipped a few Unity projects, and ours reloads scenes often. Anything to watch for with Zoom Video SDK event subscriptions?**

The Zoom plugin for Claude (partner-built/zoom-plugin in anthropics/knowledge-work-plugins) attaches two notes to its Unity Session Join Pattern, and both concern event handlers. The first is to bind and unbind Unity event handlers during the scene lifecycle. The second is to guard against stale handlers, meaning leftover subscriptions, when reloading scenes.

The example's `JoinVideoSession` method contains this subscription:

```csharp
zoomSdk.OnSessionJoin += HandleSessionJoin;
```

That method shows only the binding side. The unbinding and the protection against stale handlers are not in the sample code, so a project that reloads scenes has to add them in its own scene lifecycle handling.